**Four mistaken beliefs about Claude Tag Bundle repositories**

A Claude Tag Bundle grants Claude access to GitHub repositories in the Slack places where it is attached. The Claude Tag API (beta, Claude Enterprise organizations only) exposes that access as two lists: `repositories` for write access and `read_only_repositories` for reading only. Each belief below sounds reasonable and is wrong.

**"Two empty arrays mean the Bundle has no GitHub access."** A response can show `"repositories": []` and `"read_only_repositories": []` while the Bundle keeps access of a kind the lists omit. Access to a personal account's repositories is one example.

**"Reading the lists audits the Bundle."** The read reports the write access list and the read-only list. Since some access appears in neither, the result is a partial picture of what the Bundle reaches on GitHub and shouldn't be presented as a full audit.

**"Limiting manual changes makes the lists read-only for people."** Even with manual changes limited, the lists remain editable in claude.ai. When an API update and a claude.ai edit disagree, the later one wins.

**"A key with `write:claude_tag` can make any update."** The scope is required for changing the lists, but two restrictions can still stand in the way. The first belongs to the organization: organizations with restricted changes can't add repositories. Replacing an `owner/*` entry such as `acme-labs/*` with named repositories counts as adding, so it is blocked for them too. The second belongs to the Bundle: certain Bundles are outside what the API can change and have to be edited in claude.ai.